**Generic checklist versus calibrated review**

The launch-review skill in the product-legal plugin (Anthropic's claude-for-legal repository) names one thing that separates it from a generic checklist: the team's risk calibration table. That table records what actually blocks a launch at a given company and what is merely FYI.

| | Generic checklist | launch-review |
|---|---|---|
| Standard | The same for every company | The team's own framework and calibration |
| Severity | Set in the abstract | Matched to the team's actual practice |

The skill gives a concrete case. If the table reads "new data collection → PIA, ships in 1-2 days," where a PIA is a privacy impact assessment, the review should not say "this might require a full DPIA and regulatory consultation." A DPIA is a data protection impact assessment.

The calibration lives in `~/.claude/plugins/config/claude-for-legal/product-legal/CLAUDE.md`, which Claude is told to load first. If placeholders remain in it, Claude is to stop. Besides `## Risk calibration`, the skill reads `## Review framework` for the categories, `## Launch review process` for the output format and `## Escalation` for when to route up.

A team with no framework of its own gets an 8-category default. Even then the review is not generic. The skill treats the categories as stable framing concepts and directs Claude to research the regulatory regimes that apply to the product's sector, audience and jurisdictions before setting severity, because something that blocks in one jurisdiction or sector may be routine in another.

The result is a category-by-category memo in house format, aimed at letting a product manager know exactly what has to happen before shipping.